The staff screen at a public aquarium counts down to the next tank-sensor review, which an agent performs every ten minutes. The counter hits zero, nothing happens for a minute or so, and a keeper files a bug.

The reviews come from a scheduled deployment in Claude Managed Agents (beta header `managed-agents-2026-04-01`), which creates a session on each cron firing. The countdown uses `schedule.upcoming_runs_at`, the deployment's list of next fire times. Those timestamps reflect the exact configured schedule, and they are not a guaranteed moment of execution. To distribute load, execution is jittered by up to 15% of the interval between runs, with a floor of 5 seconds and a cap of 9 minutes.

For a ten-minute interval, 15% works out to 90 seconds, so the delay is expected behavior. A daily schedule would hit the 9-minute cap instead. The screen should present the listed time as approximate.